`repository_read_only` is an error code of the beta Claude Tag API, returned with HTTP status 400. It applies when two conditions hold together: an entry added to `repositories` would raise read-only access that the Bundle grants, and the request leaves `read_only_repositories` out. The `details` object has the type `BetaRepositoryReadOnlyErrorDetails` and names every offending entry, exactly as sent and in the order sent.

```
BetaRepositoryReadOnlyErrorDetails
  error_code: "repository_read_only"
  repositories: array of string
```